**Human review and agent review compared, as Anthropic's security webinar frames them**

Code review is a live matter for Anthropic. According to the page for its webinar "How Anthropic secures its agents," Claude writes most of the code that Anthropic merges in its own engineering. The webinar's recommendations under "Review at agent speed" give people and review agents different roles, after first tiering code by risk.

| | Review agents | Human review |
|---|---|---|
| Recommended use | Run agents that are narrow and independent. | Save it for what matters most. |

Neither column is treated as sufficient in isolation. Anthropic says that human approval alone won't catch every case of agent overreach, hijacking and misuse. Its starting assumption is broader than a doubt about people, since it holds that any single layer can fail.

The recommendation therefore has three parts: tier the code by risk, run the narrow and independent review agents, and reserve human attention for the most important work.

John Lopus and Liam Plambeck were the speakers for the session, which was scheduled for January 20, 2027, 11:00 AM to 12:00 PM PT. They were to cover Anthropic's products as well as its engineering, and then offer concrete steps that attendees can use with their own agents.